**Requiring OAuth access tokens on an MCP server written in C#**

To let only callers with a valid OAuth access token reach a C# Model Context Protocol (MCP) server over HTTP, combine two pieces on .NET 10: ASP.NET Core's JWT (JSON Web Token) bearer authentication, which checks tokens, and the MCP C# SDK. Create a `Microsoft.NET.Sdk.Web` project whose target framework is `net10.0` and add these two references:

```xml
<PackageReference Include="ModelContextProtocol.AspNetCore" Version="2.4.0" />
<PackageReference Include="Microsoft.AspNetCore.Authentication.JwtBearer" Version="10.0.14" />
```

Once the server code is in place, launch it with:

```bash
dotnet run
```